"It has decrypt permission, so it can read what it wrote, right?" A new hire on a wedding-planning assistant asks this about the role that fills the `transcripts/` folder in the company's bucket.

It can't. The bucket is the Amazon S3 destination for customer-owned storage, part of Enterprise Frontier Safeguards (EFS, in beta) on Claude Platform, where Anthropic works through seven IAM roles that each allow one kind of work. The role ending in `transcripts` writes Transcripts under `transcripts/`. It can also list their versions and permanently delete those versions. Reading a Transcript is outside its permissions.

On the bucket's KMS key, the `transcripts` role holds `kms:GenerateDataKey` and `kms:Decrypt`. The accurate note for the new hire is that the role has both key permissions and still can't read a Transcript.